**Answering from a large document collection without sending all of it to Claude**

Sending thousands of help center articles to Claude each time a customer asks something makes every request slow and expensive. An app built on the Claude API can avoid that cost by finding the matching documents and passing along only those. A question about returns brings in a few articles about returns, and Claude bases its answer on them. This pattern of retrieving the relevant documents and answering from them is called retrieval-augmented generation, abbreviated RAG.